A catering company's menu-planning agents use self-hosted Claude Managed Agents on Google Kubernetes Engine (GKE). The draft script for adopting the newer sandbox API opens with a Helm command, run from the developer's home directory. Both the order and the location need fixing.

Switching an environment from Agent Sandbox `v1alpha1` to `v1beta1` begins by deleting its warm pools, the `sandboxwarmpools` objects. The sandbox chart upgrade follows, run from the top directory of the server's release archive:

```bash
kubectl -n cma delete sandboxwarmpools --all
helm upgrade cma kubernetes/chart --namespace cma -f cma-values.yaml --wait
```

The namespace `cma`, the Helm release `cma` and the file `cma-values.yaml` are what each environment replaces with its own namespace, release and values files, adding its own `--set` options. A restart of the namespace's deployments completes the step, and the move proceeds only after the upgrade succeeds.